**Viability gate: the reachability, mount and "done" checks**

The viability gate is a check made on a Claude Managed Agents config before the job runs. Besides covering tools and credentials, it confirms three things: every external host is reachable under the environment's networking choice, every file, repo or dataset that the job references is mounted, and "done" is checkable. Anything found missing should be named and fixed before going further.